**Questions and answers: what a response reveals about a Claude user profile ID**

A user profile ID tells Claude's serving platform which end customer a request is for. These answers cover how cloud platforms treat that value, with the focus on Amazon Bedrock and Claude Models on Google Cloud (Google managed).

*Do all cloud platforms validate the ID the same way?*
No. A check on every request happens on some platforms only, so behavior observed on one platform should not be assumed on another.

*What happens if the ID is malformed on the Google-managed platform?*
Claude Models on Google Cloud (Google managed) turns the request away with a `400`. The ID goes in the `anthropic-user-profile-id` header there, not in the request body, so the header value is the one to inspect.

*Does Amazon Bedrock do the same?*
Yes, with a condition: the `400` for a malformed ID applies to the requests that can carry a user profile ID. Bedrock takes the ID in the request body.

*Can a correctly formed ID still lead to a refusal?*
It can. When a user profile has an open restriction or ban, both Bedrock and the Google-managed platform can refuse requests made for it. A refusal affecting one end customer while others are served is a reason to look at that profile's enforcement status. If the profile was created on Claude Platform on AWS, note that user profiles there don't always report restrictions or bans.

*The request succeeded. Was the ID one of mine?*
The response can't settle that on these two platforms. Rejecting malformed values is different from matching a value to your profiles, and neither Bedrock nor the Google-managed platform confirms a match by returning success.